**All my batch items succeeded. Does that prove my conversation histories pass the thinking check?**

It doesn't, if those items left `prefix_mismatch_behavior` unset. The prefix check on Claude models with preserved thinking fails when `system`, `tools`, or earlier messages changed after a thinking block was produced. The Message Batches API is an exception to the usual per-model results: an item that fails the check with that beta setting unset gets no error, and the API can drop its failing thinking blocks. This holds even for Claude Fable 5.2, which returns a 400 error for such a request outside a batch. A clean batch run can therefore include items whose thinking was invalid and possibly removed.